"That message didn't get through to Claude." is one of the specific session start errors in Claude Tag, posted in a Slack thread in place of the generic "Something went wrong starting a session" notice. It means requests arrived faster than Claude accepts them at that moment. The fix is to wait a few seconds and then mention Claude again.